**`TelemetryDestinationTestSuccess` and `TelemetryDestinationTestFailure`**

These are the two shapes of the `result` field in a Claude API telemetry destination test response. `TelemetryDestinationTestSuccess` has `type: "success"` and means that the destination answered the test span with a 2xx status. `TelemetryDestinationTestFailure` has `type: "failure"` and means that the test span was not delivered; it adds an `error` string with the reason. Both belong to the type `TelemetryDestinationTestResult`.